The OIDC issuer registered for Claude API Workload Identity Federation (WIF) varies with the Kubernetes setup:

- Self-managed clusters (kubeadm, k3s, OpenShift, on-premise) use the cluster API server.
- AWS EKS, Google Cloud GKE and Azure AKS use the provider-managed issuer URL.
- Clusters running SPIRE use the SPIRE OIDC Discovery Provider in place of the API server.
- Any other distribution or managed provider uses the issuer URL that the cluster reports.